`client.organization.workspaces.service_accounts` in the Anthropic Python SDK handles a single service account in a workspace at /v1/organizations/workspaces/{workspace_id}/service_accounts/{service_account_id}. `retrieve(service_account_id, *, workspace_id)` sends GET and `update(service_account_id, *, workspace_id, **params)` sends POST; each returns a `ServiceAccountWorkspaceMember`. `remove(service_account_id, *, workspace_id)` sends DELETE and returns a `ServiceAccountRemoveResponse`. In all three, `workspace_id` is keyword-only. Below, `client` is the SDK client.

```python
member = client.organization.workspaces.service_accounts.retrieve(
    service_account_id, workspace_id=workspace_id
)
```